At a hospital network running Slack Enterprise Grid, help desk tickets arrive from every workspace at once: `@Claude` doesn't respond at all. Rachel, the Slack administrator, is tempted to uninstall the app and start over.

She shouldn't uninstall. On Enterprise Grid, an earlier install of Claude in Slack can lose its connection and go silent in every workspace. The remedy is a reinstall that refreshes the existing install without uninstalling it. Once that is done, Rachel goes to a channel in the workspace and sends:

```
@Claude connect
```

Claude replies with a new code, and she pairs the workspace with her Claude organization using that code. Pairing puts the workspace on Claude Tag, whose channels answer with the New version by default.